Two failures explain why email graphics are out of scope for campaign execution in Anthropic's small-business plugin. Autofill on an email template yields placeholder graphics when the template has more image slots than there are photos, and variation thumbnails do not render in chat previews. Citing these problems, the plugin's canva-creator skill bars every kind of Canva use for email rows, including templates, autofill, design copies, asset uploads and exports. Wording for redirecting an owner who requests a Canva email design is in the skill's `reference/gotchas.md`.